**No call ID to reply to after a runner error**

An error `tool_result` needs the ID of the tool call it answers. That ID is unavailable when the Claude SDK throws on unparseable tool JSON before the `tool_use` block has finished, so the request has to be sent again. This is the situation in the Python stream and in both the Python and TypeScript tool runners (beta) when a tool uses `eager_input_streaming`. For the runners, the error emerges during iteration, which makes the runner loop the code to wrap.